Claude's file transfers with connectors, which let a user ask Claude to send files to connected apps or save files from them, depend on the connector itself. The feature works with directory connectors whose developers have added file support. Two conditions therefore apply to a given connector: it is a directory connector, and its developer has done the work of adding support for files.